A prompt to approve a calendar change can appear even after you've set a tool to **Always allow** or are working in the **Auto** permission mode. On Team and Enterprise plans, Claude is still able to ask first under either setting. You may also find fewer approval options than expected on those plans, because an organization's Owner or Primary Owner can restrict the choices for the Google Calendar connector.